**Q: My `create_shipment` tool takes an address object nested inside a recipient object, plus a few optional fields. Beyond the schema, how can I show Claude what a good call looks like?**

Consider adding `input_examples` to the tool definition in your Claude API request. The field is meant for complex tools: ones with nested objects, optional parameters or format-sensitive inputs. Yours meets two of those criteria.

`input_examples` takes an array of example input objects. Every object in it has to be valid against the tool's `input_schema`, the JSON Schema for its parameters, so each sample needs the required fields and the correct nesting. You might supply one shipment with only the mandatory fields and a second with the optional ones filled in. Keep the `description` detailed too, since it remains the most important factor in tool performance.